A review that treats a B2B processor agreement no differently from a consumer-controller agreement is one result of leaving the privacy-legal plugin with a generic configuration. The other results are a default data processing agreement position, a default privacy impact assessment format and a default workflow for data subject access requests. The cause is that all of the plugin's commands read from the configuration produced by the setup interview. This explanation of why setup matters appears in the plugin's cold-start-interview skill in the GitHub repository anthropics/claude-for-legal.